Thinking tokens, the tokens Claude spends reasoning before it answers, have no price of their own on Claude Platform. They are billed as output tokens, so the model's regular output rate applies to them. The charge is the same whether the response shows the thinking or leaves it out. A response can carry a summary of the thinking, and the work of writing that summary adds nothing to the bill.